The canva-creator skill in Anthropic's small-business plugin specifies what Claude says once HubSpot social posts have been staged. Its HubSpot Campaign Staging Reference gives this wording: "Posts are scheduled and will publish automatically. You can cancel or edit any post in HubSpot before the send time." The message belongs to the step in which Claude verifies the scheduled queue after staging all posts.